**After each agent run I'd like to show "here's what this run wrote to memory". Do I have to snapshot the store before and after and diff it?**

There is no need. Claude Managed Agents keeps a memory version, an immutable snapshot, for every mutation, and ListMemoryVersions can narrow them to one session:

```
GET /v1/memory_stores/{memory_store_id}/memory_versions?session_id={session_id}
```

Swap in `api_key_id` when the question is what a given API key changed. Results arrive newest-first, so reverse them if your view should read in chronological order. The same endpoint also filters by `memory_id`, `operation`, `created_at_gte` and `created_at_lte`. Being a memory store endpoint, it uses the beta header `agent-memory-2026-07-22`; adding `managed-agents-2026-04-01` alongside it returns a 400.